List Plugin Installation Settings is a Claude API endpoint that lists the installation settings of an organization-owned Plugin, which are the settings that say which members the Plugin is for. Results are ordered with the most recently created setting first. The request uses the `GET` method and identifies the Plugin by its `plugin_id` in the path:

```
GET /v1/organizations/plugins/{plugin_id}/installation_settings
```